# DocuSign tools in the contract-review skill: used and forbidden

The contract-review skill in Anthropic's Small Business plugin reaches DocuSign through an MCP connector, which gives Claude tools for working with envelopes, the DocuSign items that carry documents to recipients for signature. The skill's instructions name five tools. Two are part of the workflow and three are ruled out, because the skill is review-only.

| Tool | Standing in the skill | Detail |
|---|---|---|
| `getEnvelopes` | Used | Lists envelopes awaiting recipient action |
| `getEnvelope` | Used | Gets the full details of one envelope by its `envelopeId` |
| `triggerWorkflow` | Never called | Falls under the ban on moving an envelope forward in the signing process |
| `updateEnvelope` | Never called | Claude must not use it to modify the document |
| `createEnvelope` | Never called | The instructions give the reason: "this skill is review-only" |

Both permitted tools retrieve information. The skill calls `getEnvelopes` with the params `{ status: "sent" }` or `{ status: "delivered" }`, since those two statuses mark envelopes that are still waiting on a recipient. For a specific contract, it then passes the `envelopeId` to `getEnvelope` and downloads the document for reading.

The prohibition on advancing an envelope is wider than one tool name. Claude is told never to call `triggerWorkflow` "or any action that moves the envelope forward in the signing process," so another action with that effect is equally off limits.